**The wiring check and the recompute check**

The wiring check and the recompute check establish that an eval can be trusted for hill-climbing a Claude-powered app. The first proves that the mechanism being tuned is actually connected. The second proves that the headline score recomputes from the raw per-case results. Both are completed before round one. A loop that skips them may be tuning a disconnected mechanism or a mis-aggregated number, which means improving an artifact and shipping nothing.